**Recipe: from an empty directory to Claude answering in one Slack channel**

*Result:* Claude is on in a single channel and has stored instructions, all declared in HCL with Anthropic's Terraform provider.

*Works for:* Claude Enterprise organizations only. The provider's `anthropic_beta_claude_tag_*` resources call the Claude Tag API, the beta API (header `experimental-claude-tag-2026-10-21`) for Claude's settings in Slack. This recipe uses `anthropic_beta_claude_tag_slack_channel`. Its workspace counterpart is `anthropic_beta_claude_tag_slack_workspace`.

*Ingredients*

- The Claude Tag API prerequisites
- The installed Terraform provider
- Your Claude Enterprise organization's ID
- An Enterprise Admin API key with `read:claude_tag`, and with `write:claude_tag` because this recipe applies a change
- Slack's own IDs for the workspace and the channel

*Method*

1. Put the key in the `ANTHROPIC_API_KEY` environment variable, where the provider reads it.
2. In the provider block, set `organization_id` to the organization's ID.
3. Look the channel up with the Claude Tag API. The remaining steps assume that it isn't returned.
4. Declare the channel:

```hcl
resource "anthropic_beta_claude_tag_slack_channel" "incidents" {
  slack = {
    workspace_id = "T01ABCD2EFG"
    channel_id   = "C0123456789"
  }

  settings = {
    enabled = true

    instructions = <<-EOT
      Answer in the thread of the alert or report you're asked about.
      Lead with what's broken and who's affected, then the next step.
    EOT
  }
}
```

5. Run `terraform apply`.

*Caution:* When step 3 does return the channel, it's already set up. Applying this block would clear every stored setting that it doesn't list, apart from the channel's reply mode, with no way to restore them. Import the channel or add the settings worth keeping before you apply.